Sofia, a product manager experimenting in Google Colab, has been pasting her tokens straight into notebook cells and deleting them by hand after each session. She wants the code to pick the values up from somewhere else.

The Claude Cookbook tutorial "How to build a RAG system using Claude and MongoDB" (March 6, 2024), a Python notebook for a retrieval-augmented Claude chatbot, reads such values from Google Colab secrets. It imports `userdata` from `google.colab`, which gives access to environment variables stored in Colab secrets, and then fetches a value by name:

```python
from google.colab import userdata

hf_token = userdata.get("HF_TOKEN")
```

The notebook repeats the pattern for its VoyageAI key with `userdata.get("VOYAGE_API_KEY")`. Since `userdata` comes from the `google.colab` module and reads Colab secrets, it suits Sofia's setup as long as she stores her values there under those names.